A QA lead at an online furniture shop spends her mornings switching between browser test results, build logs and a list of hand-run checks. She wants to ask about all of it in ordinary sentences from her coding assistant.

TestDino Plugins addresses this. It is the set of official plugins and integrations for TestDino (app.testdino.com), and it connects Playwright, CI/CD and AI coding agents to a team's test data through the TestDino MCP server, the service an agent calls to reach that data. With it she can inspect runs, debug flaky tests and manage manual testing in natural language.

The plugin's README shows an MIT license and sits at `testdino/README.md` in the GitHub repository anthropics/claude-plugins-community. That repository is marked deprecated and will be archived and then deleted; it points people to claude.ai/plugins to find plugins.